**Entries of `tools.memory_toolset_20261030.configs`**

Each element of `tools.memory_toolset_20261030.configs` describes one memory tool entry of a Managed Agents agent on Amazon Bedrock, as read by the `anthropic_beta_bedrock_agent` data source in the Anthropic Terraform provider (public beta). An element has four read-only attributes. `enabled` is a Boolean. `name` is a String holding the memory tool identifier. `permission_policy` is the permission policy for tool execution. `type` is a String whose value is the same as `name`.

```text
tools.memory_toolset_20261030.configs
  enabled            (Boolean)
  name               (String)
  permission_policy  (Attributes)
  type               (String)
```